A theorem-exploration tool for university students feels sluggish, and the monthly bill has jumped. In the logs, the developer finds that every request to Claude Fable 5.2 uses the highest setting available.

That setting is `max`, the top level of the effort parameter. At `max`, Claude Fable 5.2 optimizes for capability with no regard for token cost. Compared with `xhigh`, the next level down, it runs slower and costs more, and the improvement is often small. Claude Mythos 5.2 follows the same recommendations.

Two uses justify `max`: measuring the model's ceiling, and the rare task where neither time nor tokens matter. Everyday student traffic is neither. The developer can keep `max` for a benchmark run and change `output_config.effort` on production Messages API requests to `high`, the recommended starting level for this model.